**Decision guide: choosing a starting point with TravExp for Claude**

The TravExp plugin for Claude provides a pair of tools, `generate_itinerary` and `text_to_itinerary`, and its listing in the Claude marketplace describes two ways into a trip plan. The questions below sort out which way fits a given traveler.

**Is there an itinerary already?**

If no plan exists, the traveler can begin a new one from scratch. TravExp creates rich, interactive travel itineraries directly in Claude, and its listing says they are fitted to where the traveler is going, the time of year and the traveler's own preferences.

If Claude has already produced an itinerary, the traveler does not need to begin again. The listing says that any Claude-generated itinerary can be turned into a TravExp experience, which is the listing's term for the converted result. That claim is made specifically about itineraries that Claude generated.

**Does the plan need more work afterward?**

Both routes lead to the same next step. A traveler who wants to keep adjusting the trip can continue refining it on TravExp, and the listing puts that move at a single click.

| Situation | Route described in the TravExp listing |
|---|---|
| Nothing planned yet | Start a new trip plan |
| Claude already generated an itinerary | Transform it into a TravExp experience |
| The trip needs further refinement | Continue on TravExp with one click |

The plugin's marketplace page is claude.com/marketplace/plugins/travexp.